**Showing markdown as HTML in a review page**

To display a markdown document with its formatting, each line can be checked in turn. A triple-backtick fence line is not shown; it flips the `inCodeBlock` flag, which opens or closes a code-block-wrapper div. A "# " prefix yields an h1 and a "## " prefix an h2. Two replacements handle inline code and bold text, and they apply only outside code blocks:

```javascript
renderedLine = renderedLine.replace(/`([^`]+)`/g, '<code>$1</code>');
renderedLine = renderedLine.replace(/\*\*([^*]+)\*\*/g, '<strong>$1</strong>');
```

The document-critique template in Anthropic's playground plugin prescribes this approach.